Every event on a concert-listing site has a poster stored as a link in the database. A nightly Python job downloads each poster, encodes it and sends it to Claude Opus 5.6 to ask who is playing. The developer would like to delete the download-and-encode code.

The Claude Messages API accepts the address itself. An image block with a `url` source sits in the `user` message's `content` array, next to a `text` block with the question:

```python
import anthropic

message = anthropic.Anthropic().messages.create(
    model="claude-opus-5-6",
    max_tokens=1024,
    messages=[{"role": "user", "content": [
        {"type": "image", "source": {
            "type": "url",
            "url": "https://platform.claude.com/docs/images/vision-example.jpg",
        }},
        {"type": "text", "text": "What is in the above image?"},
    ]}],
)
```

The job swaps in each poster's link for the sample address. JPEG, PNG, GIF and WebP images are supported, and the answer is read from the response's `text` block.